**"File not found" errors with `${CLAUDE_PLUGIN_ROOT}` paths**

"File not found errors" is a troubleshooting entry in the plugin-features reference of Anthropic's plugin-dev command-development skill. It concerns Claude Code plugin commands that build paths from `${CLAUDE_PLUGIN_ROOT}`, the variable holding the plugin directory's absolute path, as in this file reference:

```markdown
@${CLAUDE_PLUGIN_ROOT}/templates/report.md
```

The entry advises verifying that the file exists in the plugin directory, checking that the path is correct relative to the plugin root, and ensuring that file permissions allow reading or execution.